**Which versions of the Anthropic Rust SDK are covered by its security policy? Just the newest one?**

Just the newest one appears there. The supported versions table in the security policy of the Anthropic SDK for Rust, found in SECURITY.md in the anthropics/anthropic-sdk-rust repository, contains a single row:

| Version | Supported |
| --- | --- |
| latest | Yes |

That row marks the latest version as supported. No older release and no numbered version has an entry in the table, so the latest version is the only one that the policy lists as supported.